**Q: Component View vs Client View in the Zoom Meeting SDK for Web. Which one for a Vue app with its own layout?**

Component View. According to the Meeting SDK web reference in the partner-built Zoom plugin for Claude, Component View consists of flexible, embeddable UI components, and its listed use cases are custom layouts and React/Vue integration. That matches a Vue app whose page design you control.

Client View is the other option. It provides the full-page Zoom meeting experience, and it suits a quick integration where the standard Zoom UI is acceptable. If you wanted a meeting running soon and had no layout of your own to fit it into, Client View would be the one to use.